Kodif applies Claude to agent productivity as one of three main uses described in Anthropic's case study of the customer support automation platform. Claude analyzes incoming tickets, works out the customer's intent, and draws on knowledge base articles to generate responses. To keep those responses comprehensive, the system incorporates context from previous tickets and relevant documentation. Kodif accesses Claude in Amazon Bedrock.